**Who said what: three World Wide Technology leaders on Claude**

Anthropic's case study of World Wide Technology (WWT), a technology solutions provider, draws on three named leaders.

**Greg Schloemann, VP, AI Transformation Office.** His subject is quoting. He called selling hardware and software to Fortune 100 customers "very complex and very customized." Before Claude, even a routine quote cost a sales operations advisor 20 to 30 minutes of assembly from supplier platforms and WWT's own systems, and any manual step could let an error reach the customer. The Claude automations that sales operations built include validation of the bill of materials, the list of hardware and software in a configuration. The check confirms that this list matches the customer's request and carries correct vendor pricing. Schloemann said that automating routine quotes frees advisors for complex, high-value work and gives them more time to support sellers and customers.

**Marc DeSantis, Senior Director responsible for the AI Center of Excellence.** He spoke for the engineering side, which began with Claude in February 2026, when Claude Opus 4.5 had already changed what WWT's engineers expected from AI-assisted development. He said earlier coding tools were falling short, whereas Claude could act as an agent that carries a coding task through many steps. In his words, engineers could "actually start to use agent coding, and not just line-by-line autocomplete."

**Chad Bockert, SVP, AI Transformation Office.** He commented on a new pre-sales application that business users mostly built themselves with Claude. WWT was taking it through security review when the case study was written, with the aim of reaching sellers company-wide. Bockert regarded it more as a growth story than an efficiency one, and as the kind of project that "would have never made a priority list."